Limiting the damage a requested shell command can do takes two layers of unequal strength in a Claude API bash tool application. The strong layer is isolation, with the entire bash session placed in a container or a virtual machine. The weak layer is a check on each command, useful for catching obvious mistakes and nothing more. If that check lists banned commands, anything its author overlooked passes, which is the flaw of a blocklist. The preferred form lists only permitted commands and is called an allowlist.